A grant writer at a nonprofit has two wishes for the office Slack agent. Its drafts should be checked against a scoring guide and reworked, and it should be able to call a lookup function that runs on the nonprofit's own server.

The Slack × Claude Managed Agents quickstart in anthropics/claude-quickstarts suggests an extension for each wish.

Outcomes provide a rubric-graded iterate loop. To use them, the bridge sends a `user.define_outcome` event instead of a `user.message` event.

Custom tools provide host-side execution, which fits the lookup function. They work through a pair of events, `agent.custom_tool_use` and `user.custom_tool_result`.

The quickstart's CLAUDE.md has Claude offer both only after the base bridge works, and pull the exact shapes from the `/claude-api` skill's `shared/managed-agents-*.md` docs.